**Memo to a team lead: the cost and speed case for programmatic tool calling**

You asked whether our Claude API search agent should adopt programmatic tool calling. The feature has Claude write a script that calls our tools inside a code execution container, and it addresses two costs of traditional tool use.

The first cost is time. Traditional tool use makes a round trip through the model for every tool call. When a script makes the calls, Claude is not sampled between them, so workflows with many calls see reduced latency.

The second cost is tokens. Results of programmatic calls go to the running code and stay out of Claude's context window. The code can discard or summarize most of a large result, and Claude works from the final output once execution is complete.

There is published evidence for search workloads. On agentic search benchmarks such as BrowseComp and DeepSearchQA, which test multistep web research and complex information retrieval, adding programmatic tool calling on top of basic search tools improved performance by an average of 11 percent while using 24 percent fewer input tokens.

Our model choice has to come from the supported list. Within the Opus family, that means claude-opus-5-6, claude-opus-5-5, claude-opus-5, claude-opus-4-8, claude-opus-4-7, claude-opus-4-6 or claude-opus-4-5-20251101. Within the Sonnet family, it means claude-sonnet-5-6, claude-sonnet-5-5, claude-sonnet-5 or claude-sonnet-4-6. The request must also include the code execution tool at version `code_execution_20260120` or later.